Greta administers Windows machines and has Git Bash installed. Her Claude Code skill embeds a command written for PowerShell, and it isn't being run by PowerShell.

The cause is the default of the `shell` field in the `SKILL.md` frontmatter. This field chooses the shell for a skill's injected commands, the `` !`command` `` form and ` ```! ` blocks. It accepts `bash` or `powershell`, and defaults to `bash`, or to `powershell` on Windows without Git Bash. Because Greta has Git Bash, her skill gets `bash` unless she says otherwise.

```yaml
---
name: service-report
description: Summarize the state of Windows services
shell: powershell
---

!`Get-Service`
```

One condition applies: setting `powershell` runs these commands via PowerShell when Claude Code's PowerShell tool is enabled.